**My understanding is that Claude Managed Agents on Amazon Bedrock has a dedicated type for reaching an MCP server through a gateway, with a separate one for responses. Have I got that right?**

You have. In the beta Claude Managed Agents API for Amazon Bedrock, an MCP server connection through a gateway is specified with `BetaManagedAgentsGatewayMCPServerParams`, which is a `BetaManagedAgentsAWSAgentCoreGatewayMCPServerParams`. When API responses return that connection, the type is `BetaManagedAgentsGatewayMCPServer`, which is a `BetaManagedAgentsAWSAgentCoreGatewayMCPServer`. The names in each pair differ only by the `Params` suffix, which marks the form that you send, while the form without it is the one that you read in a response.